By the time the apply step of a GitHub Actions job starts, an identity token has to be on disk, because Workload Identity Federation lets the `ant` CLI reach the Claude API with that token instead of a stored key. An earlier step requests it from GitHub for the audience `https://api.anthropic.com`, pulls out `.value` using `jq -r`, and saves it to the path in `ANTHROPIC_IDENTITY_TOKEN_FILE`. The permission that allows the request is `id-token: write`.

```yaml
- name: Fetch GitHub OIDC token
  run: |
    curl -fsS -H "Authorization: Bearer $ACTIONS_ID_TOKEN_REQUEST_TOKEN" \
      "$ACTIONS_ID_TOKEN_REQUEST_URL&audience=https://api.anthropic.com" \
      | jq -r .value > "$ANTHROPIC_IDENTITY_TOKEN_FILE"
- name: Apply
  run: ant apply --yes .
```